Claude Platform's MCP tunnels exist so that Claude can call an MCP server that is private. The quickstart demonstrates this with a small sample server. Once the deployment is running, Claude reaches that server at `https://echo.<your-tunnel-domain>/mcp`, where the placeholder stands for the domain assigned to the tunnel, and no process listens on a public port at any point. The feature is in research preview, so a developer has to request access at https://claude.com/form/mcp-tunnels before trying it.